A graduate student has three Word files that need changes: his own grocery-style task list with a typo, a friend's short story, and a journal manuscript. He asks whether the edits should be made directly or marked up for review.

The docx skill in Anthropic's claude-agent-sdk-demos repository has a decision tree that tells Claude which route to take when editing an existing document. For simple changes to one's own document, such as the task list, it uses the "Basic OOXML editing" workflow, OOXML being the XML format inside Word files. For someone else's document, such as the friend's story, the "Redlining workflow", which records edits as tracked changes, is the recommended default. For legal, academic, business or government documents, redlining is required, so the academic manuscript must go through it.